How much damage could an AI agent do if something went wrong? The answer depends on its access. Administrative rights over cloud infrastructure make the potential damage enormous, while permission only to read from one database keeps it small. Anthropic's guide "Zero Trust for AI Agents" has a name for this measure of potential damage: blast radius.